**Reading how many findings Claude reported**

To learn how many findings Claude reported during a TypeScript Agent SDK run, read the `count` number in the result of the `ReportFindings` tool. The findings themselves come back next to it in a `findings` array. If Claude supplied a level with the call, the same value returns in `level`, which is one of `"low"`, `"medium"`, `"high"`, `"xhigh"` and `"max"`. Because `level` is optional, code should handle its absence. This result shape is named `ReportFindingsOutput`. Claude Code v2.1.196 is the minimum version, so the SDK release needs the same patch number or a later one.